Weekly or biweekly spend reviews are the tighter cadence in Claude Enterprise, used in place of the monthly review while the picture is still forming. Typical cases include the first months of a rollout, a new surface or group coming online, and a budget with no headroom. The tighter schedule is not permanent: when the need for changes begins to plateau, the organization can stretch the cadence back out.